ERP scope is a part of the Claude for Manufacturing plant profile, filled in at onboarding Step 1 according to `erp-scope.md`. It records the record types checked; the plant's subsidiary, locations and parts; where the part revision lives; which cost field means what; where production work orders come from; which source wins when a connector and an export overlap; and how long an RFQ (request for quote) may wait. Any line not yet answered says **not set** and appears on the gaps list.